The skill-creator skill in anthropics/claude-plugins-official changes how test cases are run on Claude.ai, which has no subagents and so no parallel execution. For each test case, Claude reads the SKILL.md of the skill being built and follows its instructions to accomplish the test prompt itself, one case at a time, skipping the baseline runs. The skill admits this is less rigorous than using independent subagents, since Claude wrote the skill and has full context. It still calls the approach a useful sanity check and says the human review step compensates.